**Classifiers in Claude Approvals conditions**

A Claude Approvals policy can use a classifier's answer in the `if` condition of a rule or an override, or in a `reuse` condition. Doing so carries a risk: the text of a GitHub pull request can steer the classifier. A steered answer can let the pull request merge without human review, even when the policy is enforced and the check is required. To limit what a steered answer can change, add a rule that excludes authors, using `"!pr/authors"` in the `from` list of its seats.